A hotel chain's booking chatbot runs all outgoing Claude calls through one shared throttle. When the developer added a size check before every reply, the throttle treated it as a second request and halved the number of guests served per minute.

That shared budget is unnecessary. On the Claude API, token counting and message creation have separate and independent rate limits. A call to the token counting endpoint (`client.messages.count_tokens` in the Python SDK) doesn't use up the message creation limit, and creating messages doesn't use up the counting limit.

The developer should split the throttle in two. One tracks message creation against its own limits. The other tracks counting calls against the token counting limit for the usage tier: 5,000 requests per minute on Start, 10,000 on Build, or 20,000 on Scale.